**Q: `onNotificationServiceStatus` won't compile in my Zoom Windows Meeting SDK listener. Guarding it in the header alone should be enough, right?**

No, it needs the guard in both files. According to the Windows Meeting SDK guide in the partner-built Zoom plugin for Claude (anthropics/knowledge-work-plugins), WIN32-only methods such as `onNotificationServiceStatus` fail to compile when the `#if defined(WIN32)` wrapper has been forgotten. Wrap the declaration in the .h file and the definition in the .cpp file:

```cpp
// In .h file
#if defined(WIN32)
void onNotificationServiceStatus(SDKNotificationServiceStatus status, SDKNotificationServiceError error) override;
#endif

// In .cpp file
#if defined(WIN32)
void AuthServiceEventListener::onNotificationServiceStatus(SDKNotificationServiceStatus status, SDKNotificationServiceError error) {
    // Empty implementation is fine if you don't need this
}
#endif
```

Here `AuthServiceEventListener` is the guide's class implementing `IAuthServiceEvent`, the interface that declares this method.